**Q: Each group on the literature map Claude drew for me has a "blind spots" part. What is it telling me?**

When Claude maps a set of papers by argument, each cluster (a camp of papers sharing a claim) gets a panel, and the blind-spot section in that panel is Claude's reading of what the camp consistently undertheorizes. It describes a pattern across the group's papers. This is the kind of gap that you stop seeing once you are inside a literature, which is why an outside reading helps. Because it is Claude's interpretation, check it against your own sense of the field. To ask for it up front, add to your prompt: "If I click into a group, give me the short version of what they've got and what they're missing."